**Headers for the Delete a Message Batch endpoint**

*Writing a thin wrapper around batch deletion in the Claude API. Which headers does the endpoint define, and must I send them?*

The Delete a Message Batch endpoint, `DELETE /v1/messages/batches/{message_batch_id}`, lists two headers: `anthropic-version` and `anthropic-workspace-id`. Both take string values and both are marked optional, so your wrapper can treat them as optional arguments.

In a typical curl request, the version header looks like this:

```bash
-H 'anthropic-version: 2026-10-21'
```

A request to Claude Platform on AWS shows the workspace header in use:

```bash
-H "anthropic-workspace-id: $ANTHROPIC_AWS_WORKSPACE_ID"
```

Your wrapper should also account for the endpoint's precondition: a batch must have finished processing before deletion, and an in-progress one needs canceling first.